Some GoHighLevel requests have nothing to do with AI agents, and no other installed skill fits them. For those cases, MakeBox's AI Agents for GoHighLevel plugin for Claude has a skill that can read or change the rest of GoHighLevel and can display everything MakeBox is able to do there. That skill is called `more-gohighlevel-tools`.